**Checking what Claude touched**

After asking Claude to tidy the onboarding guides in his Cowork project, a technical writer compares the folder by hand against a backup copy to see what was edited.

There is a faster way if his organization deploys Claude Desktop with its own model provider and has turned on the project coordinator. To see what Claude changed in the project's folders, he types this in the thread:

```
/diff
```

Memory changes are reported separately. A Cowork project has a memory store that persists across sessions. When Claude adds to the index of that memory or changes something there, the thread says **Updated project memory**. Selecting that notice shows what changed, so he can review the file edits and the memory index edits from the same thread.